**Two ways to add the HubSpot plugin in Claude Tag**

The HubSpot plugin, which tells Claude how to call HubSpot's API, can be added to Claude Tag in one of two ways. If the connect form for the HubSpot connector offers a box to include the plugin, the admin leaves that box selected. If the form makes no such offer, the admin adds the plugin on the Skills and plugins tab of the Claude Tag admin settings.